Thirty days before the due date is the typical reminder point for regulatory gaps that require a policy to change, under Anthropic's claude-for-legal regulatory-legal plugin. The fix varies: an amendment where a policy touches the topic but falls short, a rewrite or new section where it contradicts or silently leaves out the requirement, and a freshly drafted policy where nothing covers it. In the tracker of the gap-surfacer skill, those cases are recorded as `gap_type` values `partial`, `full` and `new-policy` respectively.